A developer reading SDK code for Claude Managed Agents (beta) may notice that a `client.beta.sessions.*` call shows no beta header, even though Managed Agents requires one. The SDK supplies it automatically. It does the same for every call under `client.beta.agents.*`, `client.beta.environments.*`, and `client.beta.vaults.*`. The required beta header that gets attached in each case is `managed-agents-2026-04-01`.